A platform engineer runs Claude Desktop as a third-party (3P) deployment behind her company's gateway and lists `fable` in the `inferenceModels` setting. After an update, some requests fail, and her gateway serves a Fable model that isn't the newest.

Claude Desktop v4.23118.1 (2026-11-09) changed `fable` in `inferenceModels` to request the newest Fable model. There is one exception: this doesn't apply if the gateway's `/v1/models` has an ID `fable` or a model tagged Fable. Requests can fail if the requested model isn't served, which matches her symptom.

To pick a specific model, she keeps the `fable` entry and adds another entry to `inferenceModels` that has the exact ID of the model her gateway serves and `anthropicFamilyTier` set to `fable`.